**Checking whether a stop hook already kept a subagent going**

A `SubagentStop` hook callback written with the Python Agent SDK (`claude-agent-sdk`) may need to know whether the subagent is still running only because a stop hook made it continue. A `True` value signals that state, and the key holding it is `stop_hook_active`. The same callback can read what the subagent said last from `last_assistant_message`, which is optional and so is best read with `.get()`. Both keys are defined on `SubagentStopHookInput`.

```python
async def on_subagent_stop(input_data, tool_use_id, context):
    if input_data["stop_hook_active"]:
        return {}
    print(input_data.get("last_assistant_message"))
    return {}
```